Two colleagues at a subtitle-timing startup disagree about a setting. One wants to read how Claude reasons about line breaks. The other refuses, certain that keeping the reasoning out of the response is what holds the bill down.

Hiding it saves nothing. On the Claude Messages API, all thinking, the work Claude does before its answer, is billed as output tokens whether or not anyone sees it. Asking for a readable summary leaves the cost the same. These two settings differ in what comes back, not in price:

```python
thinking={"type": "adaptive"}
thinking={"type": "adaptive", "display": "summarized"}
```

So the first colleague can turn on `"display": "summarized"` without adding to the bill. The second should look at effort, the control for how readily and how deeply Claude thinks. Lowering it is the fix when routine requests cost too much.